**anthropics/agent-sdk-workshop**

The `anthropics/agent-sdk-workshop` repository holds hands-on workshop materials for the Claude Agent SDK in Python (`claude-agent-sdk-python`). It has two parts. The guided demo lives in `01-guided-demo/` and teaches the SDK primitives through a single agent whose capabilities are switched on one by one. The breakouts live in `02-breakouts/` and teach composition and prompt engineering by letting attendees assemble agents from pre-built tools and sub-agents.